To see which arguments a Claude Code mod gave a process during `claude plugin test`, look at `e.argv` for the argument list and `e.init` for `cwd` and `timeoutMs`. Both arrive in the stub for `process.run`, which fakes success with `($, e) => ({ value: { exitCode: 0, stdout: '...', stderr: '' } })` and answers `$.process.run`. A fixed model reply works similarly: `() => ({ value: { isAnswered: true, text: '...', usage } })`, where `usage` is a token-usage object the test defines, goes to `on` as the stub for `$.model.complete`.